An archivist's app scans A4 letters at 1075×1520 and asks Claude where the signatures are. The developer needs to predict the exact picture size that Claude works on.

Anthropic's Python reference helper computes that size, before padding. One visual token covers a 28x28 pixel patch. Fitting sizes come back unchanged; otherwise a binary search along the long edge finds the largest aspect-preserving fit. The defaults are standard-tier limits.

```python
import math

def resized_size(width, height, max_edge=1568, max_tokens=1568):
    def fits(w, h):
        return (
            math.ceil(w / 28) * 28 <= max_edge
            and math.ceil(h / 28) * 28 <= max_edge
            and math.ceil(w / 28) * math.ceil(h / 28) <= max_tokens
        )

    if fits(width, height):
        return (width, height)
    if height > width:
        h, w = resized_size(height, width, max_edge, max_tokens)
        return (w, h)

    aspect_ratio = width / height
    lo, hi = 1, width
    while lo + 1 < hi:
        mid = (lo + hi) // 2
        if fits(mid, max(round(mid / aspect_ratio), 1)):
            lo = mid
        else:
            hi = mid
    return (lo, max(round(lo / aspect_ratio), 1))

print(resized_size(1075, 1520))  # (924, 1307)
```

With Pillow, she applies it as `image.resize(resized_size(*image.size))`.